**Q: I thought `client.messages.batches.create()` would hand me the finished answers, but my Python script only gets a batch object. How do I wait for a Claude Message Batch to finish?**

The Message Batches API works asynchronously, so your script needs to poll, meaning it checks the status repeatedly. With the Anthropic Python SDK, fetch the batch in a loop and leave once `processing_status` equals `"ended"`:

```python
import time

batch = client.messages.batches.create(requests=requests)

while True:
    batch = client.messages.batches.retrieve(batch.id)
    if batch.processing_status == "ended":
        break
    time.sleep(10)
```

Each pass calls `retrieve` for a fresh batch object and pauses ten seconds if work remains. That interval is an example, and `time.sleep(60)` works in the same loop. Most batches finish within 1 hour, with a maximum of 24 hours.